**Q: Which Claude models work with the pattern for nudging a quiet agent into progress updates? And is it ZDR eligible?**

On the Claude API, the pattern counts silent tool-calling steps and then sends a turn-scoped system message (one lasting until the next user message) asking for an update. It is in beta under the header `thinking-display-updates-2026-08-18`, and nine models are supported:

- `claude-fable-5-2`
- `claude-mythos-5-2`
- `claude-fable-5-1`
- `claude-mythos-5-1`
- `claude-fable-5`
- `claude-opus-5-6`
- `claude-opus-5-5`
- `claude-sonnet-5-6`
- `claude-sonnet-5-5`

It is eligible for zero data retention (ZDR), though restrictions apply to Covered Models.